A backend developer at a bank asks Emmanuel Morales, the Claude Enterprise Owner, to put her in the same role as the in-house penetration testers. She is curious about exploit development, and the role has room for more people.

Spare room is not enough. The testers' custom role holds Red Team Access, a tier of Anthropic's Cyber Verification Program (CVP) for authorized offensive security work. For Red Team Access and Specialized Access, an admin adding people after approval can add only people on the team named in the application. She is not on that team, so Emmanuel cannot add her.

A new hire on the named red team is a different case. Emmanuel can add that person to the custom role (or, in Claude Console, the workspace) without reapplying, provided the hire meets the tier's security requirements and the total stays within the tier's limit.